No configuration is needed to link Claude to a Planday account, according to the Claude marketplace listing for the early-access Planday integration. A user signs in with the standard Planday login, and the listing presents that as a secure way to connect. Both points, the secure connection and the absence of setup, are claims made by the listing for Planday.